**How to stop a slow job from blocking Claude: a running result and the wait tool**

Suppose your agent on the Claude Messages API has a custom tool, `run_remote_job`, that starts work on another system and needs several minutes to finish. Async tools let your application reply to that call immediately, so Claude carries on, and deliver the outcome once the job is done.

First check that the tool qualifies. The feature is intended for custom tools that take minutes: test runs, builds, jobs elsewhere. If the tool returns in seconds, keep the ordinary result, since a later delivery usually costs one more request and response.

**Step 1. Add the wait tool to `tools`.** Leave the definition of `run_remote_job` exactly as it is and add this entry next to it:

```json
{ "type": "wait_20261101", "name": "wait" }
```

Claude calls `wait` when it has nothing left to do or say until a result comes in. Your application answers that call, which means the waiting takes place in your code.

**Step 2. Answer the slow call at once.** Send a `tool_result` block whose `status` is `"running"`:

```json
{ "type": "tool_result", "tool_use_id": "toolu_01", "content": "Started job 12.", "status": "running" }
```

**Step 3. Send the outcome later.** When the job ends, add a second `tool_result` block with the same `tool_use_id` and no `"running"` status:

```json
{ "type": "tool_result", "tool_use_id": "toolu_01", "content": "Job 12 finished." }
```

If Claude's `wait` call is pending at that point, include a `tool_result` for it in the same `user` message.

You don't add a beta header for any of these steps, because async tools need none of their own.